**Step 5 of a prompt eval: change the prompt and repeat**

"Change prompt and repeat" is the fifth and last step of a typical prompt evaluation (eval) workflow for Claude. It begins once a baseline score is established, meaning the averaged grader score of the original prompt. The developer modifies the prompt, for instance by adding more specific instructions, and runs the entire process again. The new run shows whether the change improves performance.